One federation rule seemed tidy to the backend developer at a tool-rental shop. It issues the token that provisions Claude's route to the private stock server, so she planned to reuse that token when the app asks Claude which chainsaws are available.

That token will not cover the second job. With MCP tunnels on Claude Platform (research preview), which link a workspace to private Model Context Protocol (MCP) servers, managing a tunnel and using it need different scopes. The setup token carries `workspace:manage_tunnels`, and that scope grants no access to the Messages API.

For the app's Messages API requests, a Workload Identity Federation token (a short-lived API token minted from her identity provider) must have either `workspace:inference` or `workspace:developer`. It must also be for the workspace in which the tunnel was created, because the request has to be made there.